**Q: Skipped the report-format question in Claude for Manufacturing onboarding. What do I get?**

Full detail, which is the default. The `onboarding` skill asks one optional report-depth question in Step 5: *"Do you want reports summary-first with the detail behind it, or full detail?"* An answer is stored in the plant profile, the configuration that onboarding produces, and two skills read it: `ncr-writeup` and `root-cause-capa`. If you defer the question, the skill does not ask it again, so those skills work from the full-detail default.